**I like to see exactly what goes into my test files. Can I skip the interactive setup and hand-write an eval case for my Claude Code plugin?**

You can. The recommended path is to let Claude write the cases with `claude plugin eval init`, but the `--bare` flag gives you a blank template:

```bash
claude plugin eval init --bare first-case
```

This creates a case named `first-case` containing a placeholder `prompt.md` and one placeholder grader, `graders/criteria.md`. It runs nothing. Replace the placeholders with your own prompt and grading rubric, save the files, and run the case from the plugin root:

```bash
claude plugin eval .
```

If the directory isn't trusted yet, the run first asks `Trust this plugin directory? [y/N]`. Plugin evals need Claude Code v2.1.269 or later.